**Python method names for queue stats and stop?**

*Managed Agents, self-hosted environment, Python SDK. Nothing obvious directly on `environments`.*

Look one level deeper, under `client.beta.environments.work.*`. `stats(environment_id)` returns statistics for the work queue that your workers poll. `stop(work_id, environment_id=)` stops one work item and returns `work.state`.

```python
import anthropic

client = anthropic.Anthropic()  # API key, on a machine other than the worker host


def queue_stats(environment_id):
    return client.beta.environments.work.stats(environment_id)


def stop_item(work_id, environment_id):
    return client.beta.environments.work.stop(work_id, environment_id=environment_id)
```

Both beta methods are control-plane calls that authenticate with `x-api-key`, not with the worker's environment key. Run this code outside the worker host, where the organization-scoped key isn't exposed to the agent's tool calls.